Oskar, a student building his first web project, drafted a message that said only "Claude keeps crashing, please help." A classmate told him nobody could act on that, and he asked what a useful report looks like.

A problem report about the Claude Desktop app, including its Code tab where Claude Code runs, should contain four things:

- the desktop app version
- the operating system
- the exact error message
- relevant logs

Oskar should quote the error word for word instead of paraphrasing it. For the logs, he opens **Help > Troubleshooting** and selects the item that starts with **Show Logs**, which saves them as a zip file. He can ask for help through Help → Get Support in the app or at https://support.claude.com/. Any log excerpt headed for a public issue needs a read-through first, because it may include file paths and other environment details.